# How the claude-cookbooks Knowledge Graph Guide Defines a Correct Extraction

A knowledge graph records entities, the named things in a text, and relations, the connections between them. Anthropic's claude-cookbooks repository includes a guide in `capabilities/knowledge_graph` that teaches how to build such graphs from unstructured text with Claude. It covers four classical construction tasks: named entity recognition, relation extraction, entity resolution and entity summarization. The folder holds the tutorial notebook `guide.ipynb`, gold-standard triples in `data/`, and precision/recall scoring scripts in `evaluation/`.

Entity extraction and relation extraction are measured by the Knowledge Graph Extraction Evaluation. It compares extracted output with a hand-labeled gold set, `capabilities/knowledge_graph/data/sample_triples.json`, and reports precision, recall and F1 for each. Precision is the share of extracted items that are correct, recall is the share of gold items that were found, and F1 combines the two. All three depend on the rule for a true positive, an extracted item counted as correct.

For entities, the rule is a name match within one document. The extracted name is first canonicalized: it is lowercased, and known surface-form variants are mapped through `data/alias_map.json`, so "National Aeronautics and Space Administration" becomes "nasa". The entity counts if that canonical name matches a gold entity in the same document.

For relations, the rule looks only at the endpoints. Both canonicalized endpoints must match a gold (source, target) pair, and the predicate, the phrase that labels the link, is ignored. "Commanded" and "was commander of" both count, and so would a semantically wrong predicate such as "destroyed" between the same two entities.